Because policies in the claude-quickstarts openshell-policy design are shaped by what Claude Managed Agents sessions used, an agent might fake evidence of use so that a rule is retained or spreads. The defence sits outside the sandbox: it follows the OpenShell gateway's stream and discards any line not explained by that sandbox's policy. An agent really exercising a rule it holds is still credited with use. The component doing this is the audit collector, `agentpolicy collect-audit`.